**Keeping Cowork working for claude.ai sign-ins**

Some organizations restrict Claude Code to a Claude apps gateway with `allowedProviders` (Claude Code v2.1.285 or later) while their people sign in to Claude Desktop with claude.ai. Cowork sessions must match that provider list, so they need an extra entry. The tradeoff is that the same entry lets Claude Code sessions go straight to Anthropic instead of through the gateway. The entry, added to the list in `managed-settings.json`, is `"anthropic"`:

```json
{ "allowedProviders": ["gateway", "anthropic"] }
```